**Q: Is it right that Gumroad reported happier employees after bringing in Claude, and not only faster output?**

Yes. Anthropic's case study on Gumroad, the e-commerce platform for digital creators, says the impact of Claude "extends beyond productivity gains" and reports that the company has seen increased job satisfaction. It ties this to two things: team members expanding their skills, and team members contributing more directly to product development. Job satisfaction is reported qualitatively, without a number attached. The case study also describes an effect for Gumroad's users, saying they get a more responsive platform that evolves to meet their needs and enhances their ability to monetize their creative work.